A freelance developer named Amara has a Python client that already shows which message templates a Model Context Protocol (MCP) server offers. When a user picks one, she needs its full text with the user's chosen document filled in. Her first idea was to copy the template into the client and do the string replacement herself.

MCP handles this step. The templates are MCP prompts (sets of user and assistant messages defined on the server), and the session's `get_prompt` method retrieves one specific prompt with arguments interpolated into it. Amara wraps that call in her client class, where `self.session()` returns the session with the server:

```python
async def get_prompt(self, prompt_name, args: dict[str, str]):
    result = await self.session().get_prompt(prompt_name, args)
    return result.messages
```

She passes the prompt's name and a dictionary of string keys and string values. The method returns `result.messages`, which already contain the values she supplied.